**Before filing "the model never uses my tool"**

*I'm about to write up that our Claude agent can't handle lookup tasks. I built a search tool for it, and the eval looks exactly as if the tool didn't exist.*

Look at the agent's tool list first, as the agent gets it during the eval, and confirm that your search tool is actually on it. When a score depends on a tool the agent should call, that confirmation is a prerequisite for trusting the score at all. A result that looks as if the mechanism does nothing calls for a wiring check before anyone concludes "the model can't do this." If the tool never reached the agent, the eval measured a harness problem, and your write-up would blame the model for it.